Account migration in Claude moves work from a personal account into an organization's Team or Enterprise workspace. It applies to people on a Free, Pro, Max, or Ultra plan whose personal account uses the same email address they use with their organization. Much of the work can come along, but not all of it. Anthropic offers two routes: a voluntary migration that the person starts, supported on both Team and Enterprise plans, and a domain claim in which an admin claims accounts on the organization's domain, which only Enterprise plans support.